**Q: I only prosecute patents and never litigate. My understanding is that the ip-legal setup interview takes that into account, beyond just noting "patents." Is that right?**

Yes. The cold-start-interview skill of the ip-legal plugin, in Anthropic's claude-for-legal repository, tells Claude to capture a sub-focus for each IP area you pick, for example "patents — prosecution and licensing, not litigation." Later questions then skip irrelevant sub-branches as well as irrelevant areas. Your case is one of the skill's two examples: a prosecution-only patent practice doesn't need the litigation approval chain. The other example is a trademark practice that does only brand protection, which doesn't need the prosecution or docketing questions.